**`usage.inference_geo`**

`inference_geo` is a field of the `usage` object that Claude's beta Messages API (`POST /v1/messages`) returns with a message. Its value is the geographic region where inference was performed for that request. The type is string or null, so client code should handle a null value. It sits at the top level of `usage`, next to fields such as `input_tokens`, `output_tokens` and `service_tier`.